**What decides whether a Claude API call from a limited sandbox fails?**

*Managed Agents, `limited` networking. Some calls pass, some don't. What's the rule?*

Two things determine the result in Claude Managed Agents (beta): what the call does, and which Claude organization owns its API key. One group of calls fails no matter whose key it carries. Deleting a memory store is an example, since even a key from the organization running the session is rejected. A second group fails only when the key belongs to another organization. Reading a session fits there: a key from the session's organization is not affected, while another organization's key fails. When you debug a rejection from a `limited` cloud sandbox, identify both the operation and the key's owner.